**Defining roles, groups and group spending on Claude Enterprise**

An organization that wants to create its own roles, organize members into groups, and put spend limits on those groups can do so after moving from Claude Team to Enterprise. The configuration is carried out by an Owner or a Primary Owner once the migration has finished. Custom roles, groups and group spend limits are configured as part of setting up role-based permissions on Enterprise plans.